Enterprise Frontier Safeguards (EFS) on Amazon Bedrock (beta) is not in effect during the period before you connect your own Amazon S3 bucket. In that period, Bedrock stores copies of your prompts and responses in storage that AWS manages. This arrangement does not count as EFS, even if Bedrock lists the feature as `enabled`.